A travel blogger pastes a chatty paragraph about a seaside town and asks Claude for a video. The paragraph could be lines for the presenter to say aloud, or it could simply describe the mood he wants.

The QuickDesign skill, from the quickdesign plugin in anthropics/claude-plugins-community, tells Claude to ask once when a user gives a paragraph of speech-style text: "Should the character SPEAK this (audio on, dialogue-matched), or use it as direction only?" The answer changes the prompt, because text meant to be spoken is kept verbatim as quoted speech so the generated dialogue matches it.

The question is not repeated needlessly. The skill says to skip it on regeneration requests where the intent is obvious, for example when the blogger later asks for another take of the same spoken clip.